When a witness's testimony contradicts earlier statements or documents, the examining attorney needs those materials ready for a confrontation. They come into play only on that condition, and the heading above them says "use if needed." The place for them is the fourth numbered part of the outline produced by the `/deposition-prep` skill, the impeachment material section, in the litigation-legal plugin of Anthropic's claude-for-legal repository on GitHub.